**Q: I'm new to the claude-for-legal regulatory plugin. Suppose our team decides to live with a flagged gap instead of fixing it. How does that get recorded, and does it note who agreed?**

Use the `--accept` argument of the `/gaps` skill, the open gaps tracker in the Regulatory Counsel plugin (regulatory-legal) in Anthropic's claude-for-legal repository.

```
/gaps --accept GAP-ID
```

With that argument, the skill tells Claude to record two things: the risk-acceptance rationale, meaning the reason the risk is being accepted, and the acceptor, meaning who accepted it. Claude is also told to set the gap's status to risk-accepted. So the record does note who agreed. `GAP-ID` is the identifier of the tracked gap. This differs from `--close GAP-ID`, which marks a gap closed with a resolution note.